Priya is building an agent that summarises overnight support tickets for her two-person software company. She wants the summaries to land in her team's chat, but her co-founder holds the workspace credential and is on a flight.

Anthropic's launch-your-agent skill anticipates this. It is a Claude Code skill in the GitHub repository anthropics/launch-your-agent, a reference implementation that helps a technical founder build on Claude Managed Agents. Its mock-connectors reference covers the case where a founder wants a connector, such as Slack, email, an issue tracker, their own backend or a brokerage, that can't be wired in the current session. It names three causes: the credential isn't on hand, OAuth is too slow, or the founder simply wants to keep moving. Priya's missing credential is the first. The skill's answer in all three cases is to mock the connector visibly and wire it later.